During an incident at a logistics firm, Rafael watched his warnings about queued Claude Code cloud sessions clear one after another. He assumed recovery, yet developers said nothing was starting at all.

The quiet was misleading. Rafael's Claude Code self-hosted environment (public beta, Team and Enterprise plans) uses on-demand runners, started by the orchestrator as sessions queue, and the orchestrator itself had gone down. Its other alerts read metrics that the orchestrator serves. `ClaudeOrchestratorSessionsWaiting`, `ClaudeOrchestratorQueueWaitHigh`, and the orchestrator's sample alert rules, such as `ClaudeOrchestratorDisconnected`, all stop firing within about 10 minutes of the orchestrator going down, so they can't be relied on to reveal the outage.

`ClaudeOrchestratorAbsent` is the alert to load for this case. It fires when no orchestrator in the namespace has been scraped for 5 minutes, with `claude-runners` replaced by the orchestrator's namespace:

```text
absent(claude_code_self_hosted_orchestrator_connected{namespace="claude-runners"})
```